**`Anthropic::Client.new` in two forms, and which one suits local work**

`Anthropic::Client.new` builds the Anthropic Ruby SDK client, either bare or with `api_key:`. The bare form resolves credentials from the environment and is the preferred choice for local development of Claude Managed Agents code, where a key should not be hardcoded. The `api_key:` form is reserved for situations in which a specific key must be injected.

```ruby
# Preferred for local development
client = Anthropic::Client.new

# Only when a specific key must be injected
client = Anthropic::Client.new(api_key: "your-api-key")
```